A newly promoted IT manager learns that his company follows an industry process for finding and fixing weaknesses, yet tickets still sit for weeks between teams. He wants to know what the process is and why it stalls. It is Continuous Threat Exposure Management, or CTEM, the security industry's process of identifying, prioritizing, validating, and remediating exposures.

The Kai case study on claude.com, about the cybersecurity startup Kai, offers an explanation for the delay. It argues that CTEM was designed to close the gap with attackers but was also designed to be executed by humans. Every phase that depends on human investigation or coordination therefore becomes a bottleneck. While the cycle is stalled, the vulnerability stays exploitable, and a process measured in weeks never catches up to attackers who move in hours.